**RevenueCat plugin: commands and agents**

The RevenueCat plugin for Claude Code, used to manage a RevenueCat in-app purchase backend, includes four slash commands and three specialized agents. Its slash commands are:

```
/rc:status
/rc:create-app
/rc:create-product
/rc:apikey
```

More involved tasks go to the agents, which are named Project Bootstrap, Troubleshooting, and Paywall Builder.